**I'm going through the InHeat Control plugin before adding it to Claude, and I jotted down that its connector points at ai.inheat.hu. Did I get the address right?**

Yes, that is correct. The connector bundled with the InHeat Control plugin is named Inheat Control, and the Claude marketplace listing says it connects to ai.inheat.hu. It is one of three components in the plugin, alongside the "control" skill and the `/project-health` command. The skill covers how to connect this connector and how to use it to answer questions about InHeat projects, buildings, apartments, controllers, heating zones and meters. Keep in mind that the plugin is read-only and is meant for InHeat customers in the European Union.